**What `-p` loads in Claude Code**

The `-p` flag runs Claude Code in headless (non-interactive) mode, as a one-shot command without the interactive UI. Used by itself, it loads the same context that an interactive session would load: hooks, skills, plugins, MCP servers and the CLAUDE.md file. A command like the following therefore picks all of those up:

```bash
claude -p "summarize the changes in this diff"
```

Adding the `--bare` flag skips every one of them.